**Q: Claude Code refused `git log --author=<address> --grep=sec.gov`, which sends nothing anywhere. I suspect the privacy mod knowingly over-blocks here. Am I right?**

You are. The mod's test is two word matches, the account's email address and a word that declares who is calling, with no parser, and false refusals are accepted for simplicity. In your command, `sec.gov` is the word beside the address. Other known cases include a call that sets a User-Agent and sends the address elsewhere, a script with the address in an `@author` tag that also holds such a word, a file written with a sign-off line and the word User-Agent, and real curl's `-user` (`-u ser`). Running the command yourself with `!` calls the shell tool with no permission check.